Resending the paused assistant content is the usual way to continue a Claude Messages API turn that stopped with `pause_turn`, the stop reason for a server-tool loop at its iteration limit. One beta feature requires something else: the follow-up request needs the resumption token from the paused response. That feature is Resumable Messages. If the follow-up request enables it and omits the token, the API can reject the request with a 400 error.